An IT administrator at a property management firm inherits a maintenance-request app and discovers that it has used the same Claude credential since launch two years ago. Several contractors have come and gone in that time, and nobody can say where copies ended up.

The practice that addresses this is key rotation: creating new Claude API keys and deactivating the old ones on a consistent schedule. Every 90 days is an example interval, and the point is to keep the routine regular. Rotation helps minimize the potential risk if a key is ever compromised. The administrator can create a new key now, switch the app over to it, deactivate the two-year-old key, and put a repeating reminder in the calendar for the next round.